**The `post-session` hook for session outcomes**

The `post-session` hook is the tool for reporting an individual session's outcome in a Claude Code self-hosted environment, a public beta on Team and Enterprise plans. Use it instead of the runner's session lifecycle Prometheus counters: `sessions_started_total`, `sessions_completed_total`, `sessions_failed_total` and `sessions_interrupted_total`. Its `CLAUDE_RUNNER_EXIT_REASON` variable differs from those counters on clean handoffs, reporting as `interrupted` events such as a release or a startup timeout, which the counters record as `completed`.